**Q: Every grader makes some mistakes. How many is too many before I start comparing models?**

The audit checklist in Anthropic's eval-audit-and-sweep skill gives a rough threshold. It tells Claude to sample a handful of predictions the grader marked wrong and read them, since in many evals a surprising fraction of "failures" are correct answers the grader did not recognise. If more than roughly one in ten sampled failures look like grader errors, the grader should be fixed before any sweep, which is the run of the eval across models and inference parameters. Otherwise, the checklist says, the sweep partly measures which model happens to match the grader's blind spots.